What permission should a school-lunch menu planner request when a district agrees to pay for its Claude usage, and is a way to renew tokens included? The developer would like to settle this before any district connects.

The OAuth scope for Linked billing, a Claude Platform OAuth beta, is `billing:attribution`. To receive a refresh token as well, the pushed authorization request that your back end sends to `auth.claude.com` asks for both:

```json
"scope": "billing:attribution offline_access"
```

That value needs **Offline access** turned on for your app. Whether a refresh token is necessary depends on how your back end bills, so not every integration asks for one.

Deciding early matters because of what happens to linked customers. If a district is already linked and you add `offline_access`, the new approval makes a new connection that replaces the earlier one.